**Running merchant-mcp-server**

merchant-mcp-server, the MCP server for the hosted merchant agent in Anthropic's anthropics/commerce-agents repository, starts with one command and listens at 127.0.0.1:8201/mcp.

```bash
python merchant-agent/managed-agents/merchant-mcp-server/merchant_mcp_server.py   # 127.0.0.1:8201/mcp
```

Six environment variables configure it: `MERCHANT_MCP_HOST`, `MERCHANT_MCP_PORT`, `MERCHANT_MCP_MERCHANT_ID`, `MERCHANT_MCP_OPERATOR`, `MERCHANT_MCP_SESSION_ID` and `MERCHANT_MCP_MEMORY_FILE`. They cover the host, port, merchant, operator, session ID and memory file.